Webhooks for Claude Managed Agents have been supported since May 6, 2026. Claude Managed Agents is the fully managed harness, launched in beta, that runs Claude as an autonomous agent in sessions. The webhook event types include session lifecycle events and vault lifecycle events, where vaults hold the credentials used for authentication.